A postdoc in an immunology lab has a trained model of her group's blood cell atlas, and a collaborator has just sent cells from a new study. She wants the model to cover them too, without starting over.

The scArches reference-mapping guide in the scvi-tools skill of Anthropic's bio-research plugin (repository anthropics/knowledge-work-plugins) calls this "model surgery" and presents it as its third workflow. scArches stands for single-cell architecture surgery, and the workflow extends an existing scVI reference model with new data. It runs in three steps. The first, "Freeze Reference Layers", loads the reference model and records its latent representation. The second, "Prepare Combined Data", labels and merges reference and query cells. The third, "Surgery Approach", picks between `load_query_data`, which the guide recommends, and retraining on the combined data when the query is large.